**Welcome note for a new engineer: how our Claude Fable 5.1 agent shortens its history**

You will be maintaining the compactor, so here is why it looks so plain. Claude Fable 5.1 has preserved thinking: when we send an earlier `thinking` block back, the Claude API checks that the conversation before it is what it was when the block was written. Rewriting an old turn costs us the reasoning after the edit, or fails the request.

We compact on the client, in the recommended shape, called simple compaction. When the transcript grows too long we condense it into a single message, and the next request holds that summary and the new user turn. No older turn is replayed and no older thinking either. The summary is a regular user message, which leaves the check with no thinking to reject.

You will notice that the summarizer reads only the last N turns and that everything earlier is thrown away. That still qualifies as simple compaction. It stops qualifying the moment anything older than the summary is sent again word for word, so resist requests to paste the first exchange back in "for context".

The compactor sometimes declines to run even though the transcript is over the limit. Look at the last assistant turn: if it holds a `tool_use` whose `tool_result` has not arrived, we are inside a tool round. That turn must go back with its thinking intact, so compaction waits until the round closes.

Finally, keep the log line that names each compaction. It marks the one sanctioned point at which the prefix legitimately changes, and we depend on it to tell intended changes from bugs.